`client.beta.organization.telemetryDestinations.create` is the beta method in the Anthropic TypeScript SDK that makes a new telemetry destination for an organization. It sends POST /v1/organizations/telemetry_destinations and returns a `BetaTelemetryDestination`. Its sibling `list` sends GET to that same path and returns a `BetaTelemetryDestinationsPageCursor`. Neither method has an ID argument, and each takes a single object of request parameters. Here `client` is an SDK client.

```ts
const destination = await client.beta.organization.telemetryDestinations.create({ ...params });
const destinations = await client.beta.organization.telemetryDestinations.list({ ...params });
```